**`client.Beta.Deployments.Run` (Anthropic Go SDK, beta)**

`client.Beta.Deployments.Run` runs a deployment. Given a context, a `deploymentID` and an `anthropic.BetaDeploymentRunParams` value, it sends POST /v1/deployments/{deployment_id}/run. The return type sets it apart from neighbors such as `Get` or `Pause`: this method of the Anthropic Go SDK yields an `*anthropic.BetaManagedAgentsDeploymentRun`, the run object, instead of an `*anthropic.BetaManagedAgentsDeployment`. An error is the second return value.

```go
// body is an anthropic.BetaDeploymentRunParams value
run, err := client.Beta.Deployments.Run(ctx, deploymentID, body)
```